A data analyst called Jonas has an agent that summarizes survey results, hosted through his company's Google Cloud project. His workaround is a calendar reminder to start it each weekday morning, and he wants to retire the reminder.

On Google Cloud (Anthropic managed), the Managed Agents Update Deployment endpoint (beta) can give the deployment, his configured agent instance, a cron schedule:

```bash
curl https://claude.googleapis.com/v1/projects/$ANTHROPIC_GOOGLE_CLOUD_PROJECT/locations/global/workspaces/$ANTHROPIC_GOOGLE_CLOUD_WORKSPACE_ID/invoke/v1/deployments/$DEPLOYMENT_ID \
    -H 'Content-Type: application/json' \
    -H 'anthropic-version: 2026-10-21' \
    -H 'anthropic-beta: managed-agents-2026-04-01' \
    -H "Authorization: Bearer $(gcloud auth application-default print-access-token)" \
    -d '{"schedule": {"expression": "0 9 * * 1-5", "timezone": "America/Los_Angeles", "type": "cron"}}'
```

Jonas supplies the project, workspace ID and deployment ID, all of which land in the URL. `gcloud` prints the bearer token from application default credentials. The `schedule` he sends is a full replacement for any earlier one, and sending null for it later reverts the deployment to manual-only.